**Sending a Zoom chat message that appears as the user**

When a message in Zoom Team Chat should show up as coming from a user, the typical call is `POST /v2/chat/users/me/messages`. Authentication for that kind of message or action goes through the authorization code flow of User OAuth. Both details belong to the user-level Team Chat API, as the Zoom plugin's team-chat skill (in Anthropic's knowledge-work-plugins repository) describes it.